Two separate limits govern when a Claude Code Discord bot acts in a guild channel. One concerns the message: the bot can be held to @mentions and replies only. The other concerns the sender: triggers can be restricted to listed members, and an empty list admits any member while the mention rule remains in force. The Discord plugin (anthropics/claude-plugins-official) stores both inside each channel's entry under `groups` in `access.json`, as `requireMention` (`true` for mentions and replies only) and the entry's own `allowFrom`.

```jsonc
"groups": {
  "846209781206941736": {
    "requireMention": true,
    "allowFrom": []
  }
}
```